**I've built a few agents and think of them as a prompt plus tools. Does Vercel break it down the same way for its eve framework?**

Vercel's breakdown has two more parts. Describing eve, the agent-building framework Vercel was releasing, Chief of Software Andrew Qu told Anthropic that there are really four things that make up an agent. Two match your model: tools and the initial system instructions. The other two are skills and channels. Skills are packaged knowledge in the format Anthropic published as an open spec, and Qu named them one of eve's core pieces. Channels, in his definition, are the interfaces for communicating with the agent.